A malformed API payload, raw JSON value or URI segment should produce a descriptive error rather than a null reference exception, and in the Anthropic SDK for C# that error is `AnthropicInvalidDataException`. Null reference arguments are caught at public entry points with `ArgumentNullException`; inside that boundary, non-nullable parameters don't need a second check. For looking something up by key, contributors write two methods: a `TryGetX` that reports a miss with `null` or `false`, and a `GetX` that goes through it and throws `KeyNotFoundException`. The conventions are recorded in CLAUDE.md of anthropics/anthropic-sdk-csharp.